A bookkeeper setting up tools for a contractor client wants to see how an invoice or a late-night web lead would be routed out of the inbox. The digest format reference for the inbox-manager skill in Anthropic's Small Business plugin includes a made-up worked example of a digest, the owner's short email summary, for a company called Okonkwo Mechanical. Its handed-off part passes three items to other skills.

A Ferguson invoice (#88214, USD 1,847) and a Sid Harvey statement (USD 612) go to the ap-processor skill, and the owner says "process my bills" to review them. A web inquiry from an Alamo Heights homeowner at 11:40pm goes to the speed-to-lead skill, where a first reply is drafted and waits for the owner's approval.